Global endpoints and regional endpoints are the two ways to reach Claude on Amazon Bedrock, beginning with Claude Sonnet 4.5, Claude Haiku 4.5, and Claude Opus 4.5 and continuing with later models. A global endpoint uses dynamic routing, and its aim is maximum availability. A regional endpoint guarantees that data is routed through specific geographic regions. The two are priced differently: the regional type includes a 10 percent premium over the global type.